An insurance-quote comparison service moved from one Claude API agent to several helper requests fired off together, one per provider. Quotes arrive sooner, but spending per comparison went up, and the product owner has set a cost limit.

These helpers are subagents: separate requests, each with its own context, that return only their findings. Two things bear on the bill. Each subagent reads its own context, which can add cost. Also, requests sent at the same moment don't share a prompt cache, so common instructions at the start of simultaneous requests can't be counted on for cache savings between them.

The cost limit applies to the whole configuration, main agent and subagents together. The developer should add up every request belonging to one comparison and hold that total against the limit, judging it beside the whole task's seconds and quality.